An event planner spends most of his day walking venues and meeting caterers. Back at his desk sits a job that he would happily give away: comparing a stack of vendor options. So far he has been chipping at it in ten-minute gaps between appointments, and it never gets finished.

Claude Cowork, from Anthropic, is meant for handing off work of this kind. The pattern has three steps: the person briefs Claude on a task, steps away, and comes back to the results. The work can be steered from anywhere, which matters to someone who is rarely seated. He would write a brief describing the comparison he wants, leave for his site visit, and review what Claude produced on his return. Free material on Claude Cowork is available at Claude Academy (academy.claude.com).